**The six meal planning guidelines**

The meal planning guidelines in Claude Academy's Building with the Claude API course are a numbered list added to a prompt to tell Claude what each meal plan should contain. The text added was:

```
Guidelines:
1. Include accurate daily calorie amount
2. Show protein, fat, and carb amounts
3. Specify when to eat each meal
4. Use only foods that fit restrictions
5. List all portion sizes in grams
6. Keep budget-friendly if mentioned
```

The sixth item is conditional and applies only when a budget is mentioned.